An exit code of 0 from a scripted Claude Code ultrareview (research preview) doesn't mean the code is bug-free, as it signals completion with or without findings. Code 1 covers a failed launch, a stopped review, a cloud session error, an elapsed timeout, and an untrusted folder. Ctrl-C gives different results by timing: at the trust question it yields 1, just like `n` or Enter, but during launch, the wait for findings, or the `--post` comment it yields 130. These are the exit codes of `claude ultrareview`.